**Internal tooling only, no customers on Claude. Azure subscription verified, not linked. Which errors let me relink on my own?**

Two messages in Anthropic's Verification Portal can justify another attempt in your situation:

* **"No Claude usage found in Microsoft Foundry for this subscription":** check that you use Claude in this subscription. If no Claude model is deployed there, deploy one and link again. If one was already deployed, contact your account team.
* **"Claude usage in this subscription is already linked somewhere else":** link once more. If the same message returns, contact your account team.

Keep the Azure setup unchanged, because access was verified. Neither retry applies to a company whose own customers use Claude through its product; such a company contacts its account team and doesn't link again.